After Marcus changed which model reviews actions in Auto mode, his QA engineers reported that every reviewed action was blocked. He then considered switching to Opus 5.5, hoping a newer model would fix it.

In Claude Desktop on 3P (third-party), `autoModeClassifierModel` sets the model for Claude Code's built-in safety check until Anthropic ends that check. The value must be the provider's ID for an Anthropic model. If `inferenceModels` is set, the ID has to be listed there and in any group's model list. When the provider refuses the model, the check blocks every action it reviews, so Marcus first confirms that his provider accepts the ID.

Opus 5.5 would not help: IDs for Claude Opus 5, Sonnet 5.5 and Opus 5.5 are ignored. Weaker models carry a different risk, since they may allow what the default would block. Leaving the key unset lets Claude Code choose.